**Q: I assumed "Model IDs and versioning" would tell me when a Claude model gets retired, since versions come and go. Am I on the wrong page?**

For retirement, yes. The Claude Platform docs split these topics across two pages:

- **Model IDs and versioning** (https://platform.claude.com/docs/en/about-claude/models/model-ids-and-versions) explains how model IDs, aliases and pinned snapshots work.
- **Model deprecations** (https://platform.claude.com/docs/en/about-claude/model-deprecations) gives lifecycle status and retirement commitments for each Claude model.

Take Claude Opus 5.5 as an example. A question about how the identifier `claude-opus-5-5` works belongs to the first page. A question about whether that model is still active, or the earliest date it could be retired, belongs to the second.